**Q: Aren't permission modes and sandboxing in Claude Code basically the same thing?**

They control different stages of an action. A permission mode decides whether a tool call runs at all and whether you are prompted first. Isolation, such as the sandboxed Bash tool, the sandbox runtime, a container, or a VM, restricts what a command can access once it is running.

The two work together. When a permission mode lets actions run without asking you, the isolation boundary limits what those actions can reach. With `--dangerously-skip-permissions`, for example, Claude acts without asking you first, so the boundary you chose is what protects your system.